For lawyers, deeper insights for contract negotiations and legal strategy, and for tax professionals, an understanding of multiple perspectives on complex issues, are the benefits that Anthropic's case study attributes to Thomson Reuters' integration of Claude in Amazon Bedrock. Thomson Reuters CTO Joel Hron saw "tremendous value in giving professionals multiple sides and perspectives of complex problems," beyond simply getting information to them faster.